**Async tools in the Claude TypeScript SDK: client, wait tool and status**

`new Anthropic({ maxRetries: 10 })` creates a TypeScript client that retries a request up to 10 times. An async-tools program on the Claude Messages API pairs that client with two more pieces. The wait tool, which Claude calls when it has nothing to do until a result arrives, is an entry in an `Anthropic.ToolUnion[]`. The `status` field sits on an `Anthropic.ToolResultBlockParam` and marks a call as unfinished.

```typescript
// client
new Anthropic({ maxRetries: 10 })
// entry in an Anthropic.ToolUnion[]
{ type: "wait_20261101", name: "wait", max_wait_seconds: 600 }
// field on an Anthropic.ToolResultBlockParam
status: "running"
```